Finaloop is a plugin listed in the Claude marketplace on claude.com. Its maker is the company of the same name, Finaloop, and the listing carries the label "Anthropic verified". The plugin's stated function is to let users work with their Finaloop books and business data from their AI assistant. The listing describes it in one line: "Work with your Finaloop books and business data from your AI assistant."